ML/data-science work, general programming, and code built on another AI SDK such as OpenAI leave Claude's API reference skill inactive. Other activity turns it on automatically. One trigger is an Anthropic SDK import, `anthropic` in Python or `@anthropic-ai/sdk` in TypeScript/JavaScript. Another is asking Claude to debug, optimize, or build with Managed Agents (beta), the Claude API, or an Anthropic SDK. The last is adding, changing, or tuning a model reference or a Claude feature in a file, namely prompt caching, adaptive thinking, compaction, tool use, batch, files, citations, or memory. The Agent Skill in question is `claude-api`.